Seeing which orders need attention, and checking an order's status, tasks and messages, is possible through an assistant once it is linked to a user's Connect account. That account belongs to the service where real estate agents, lenders and other closing parties work with their title company. The Claude marketplace listing that describes this link is for the Qualia Connect plugin.